When an Identity Provider's SAML certificate or OpenID Connect client secret changes, the new credential has to be entered on the Claude side and then checked. A Claude Console admin opens platform.claude.com/settings/identity, while a Team or Enterprise plan uses claude.ai/admin-settings/organization. The sequence ends with saving and pressing "Test sign-in" on that same page to verify single sign-on. It starts with the button in the Authentication section labeled "Manage SSO."